Models with preserved thinking on the Claude API, a group that includes Claude Haiku 5.5, Claude Sonnet 5.5, Claude Opus 5.5 and Claude Fable 5.2, tie their thinking blocks to the conversation that came before them. If an application edits an earlier turn, for example by cutting a tool result down to a line, the thinking blocks that already follow that turn become invalid. The request can then get a 400 error. Client-side pruning, meaning application code that shortens old tool results, should therefore not be used with these models.